**"Use the console on your server": sign-in and visibility**

"Use the console on your server" is the guide to the console of a self-hosted Claude Managed Agents server. It covers two things: how to set up sign-in, and who sees what in the console. The console also matters for risk detection, the feature that has Claude review agent sessions for risky behavior, because clicking **Run check** there starts a check right away. What leaves your network and who can reach the server are treated separately, in "Data and access in self-hosted Claude Managed Agents".